**Owner and engineer roles in an MCP tunnel compromise**

The Owner and the engineer who runs the tunnel stack begin a Claude Enterprise MCP tunnel compromise response together. An Owner, meaning someone with the Owner or Primary Owner role, starts by archiving the tunnel and performs the steps assigned to the Owner. The engineer starts by saving the logs, performs the remaining steps, and runs the commands in each cluster and host. Once the logs are saved, the engineer goes on only for a tunnel that is archived, apart from the check of each tunnel.